**Would a broader IAM role clear up any 403 on Claude Models on Google Cloud (Anthropic managed)?**

Not every one. On that platform, Google Cloud inspects each request before passing it along to Anthropic, and there are three things to check:

1. Confirm that `claude.googleapis.com` is enabled on your project.
2. Confirm that the caller's IAM role allows the request.
3. Read the message. If it says `Permission 'UNKNOWN' denied`, look at the request's path.

The third case is where changing roles gets you nowhere. That wording means Google Cloud doesn't offer the route you called, so no IAM role, however broad, can fix it.